`metadata` on a Claude Platform user profile merges key by key during an update through `POST /v1/user_profiles/{id}`. A key you send overwrites its stored value, an empty string deletes the key, and any key you leave out stays as it is. This Python SDK call deletes `trial_cohort` and leaves the other keys intact:

```python
client = anthropic.Anthropic()

profile = client.user_profiles.update(
    profile_id,
    metadata={"trial_cohort": ""},
)
```